**`issuer_url` in Update Federation Issuer**

`issuer_url` is an optional string (minimum length 1) in the body of the Claude API's Update Federation Issuer endpoint, which edits a registered external OIDC identity provider. Setting it replaces the `iss` claim value that tokens are matched against. For a discovery-mode issuer that has no `discovery_base`, the field has a second role: Anthropic fetches the OIDC discovery document and signing keys from this URL. Changing it on such an issuer therefore repoints the JWKS (JSON Web Key Set) source as well.

```json
{"issuer_url": "https://token.actions.githubusercontent.com"}
```